A team adopting Anthropic's On-Call Kit is not expected to keep the CI failure names it finds in the templates, since those names only hold a place and are not default settings. The categories a team actually ends up with are drawn from its own past incidents. That discovery happens during the mining phase of the kit's setup skill, oncall-setup, which works out the team's failure classes from the team's history.